An archivist at a local history society receives a digitized newsletter from a volunteer, and the file appears to be damaged. He would like to try fixing it from the terminal before asking the volunteer to send it again.

The troubleshooting part of the PDF skill's REFERENCE.md, in the research-agent demo of the anthropics/claude-agent-sdk-demos repository, covers corrupted PDFs. It recommends qpdf, a command-line tool, for the repair and gives two commands in this order:

```bash
# Use qpdf to repair
qpdf --check corrupted.pdf
qpdf --replace-input corrupted.pdf
```

He runs the `--check` command on the damaged file first, and then the `--replace-input` command on the same file. In both lines, `corrupted.pdf` stands for the name of his own document. The same reference lists qpdf under the Apache License.